A parent channel is among the levels that can be named as the origin of Claude's session environment, guest policy or instructions in Slack. Its identifier starts with `slch_`, and the Anthropic Terraform provider reports it in a read-only string called `slack_channel_id`. That string is the single field of `slack_parent_channel`, a level found under `sources.environment_id`, `sources.guest_policy` and `sources.instructions` in the `anthropic_beta_claude_tag_slack_workspace` data source.

```
slack_parent_channel
  slack_channel_id   (String, read-only, starts with slch_)
```